`allowManagedHooksOnly` was added to Setup for third-party (3P) deployments in Claude Desktop v20.24353.0 (2027-01-05). Set to `true`, it stops hooks that come from repositories, users, skills and every plugin, and the organization's own plugins are no exception. The value `true` turns off `/goal` as well. On a device that has Claude Code managed settings, sessions follow those settings instead of this one.